**Can I reuse our security audit key for a monthly cost report?**

*We already have an Enterprise Admin API key with `read:org_audit`, and finance wants usage numbers and each person's spend limit.*

Not with that scope alone. `read:org_audit` is a read-only scope built for security audits, and its coverage stops at a fixed list: Admin API user management reads, Compliance API reads, Plugins API `GET` endpoints, Connectors API `GET` endpoints (in beta), and the IP allowlist read endpoint (in beta). The analytics APIs and the Spend Limits API fall outside that list.

For the finance report, use a key with `read:analytics` for usage and cost reports and `read:spend_limits` for the limit that applies to each member. The primary owner can select both scopes.